A math tutor who codes on weekends is building a shared drawing board for her Zoom lessons. She has settled on conflict-free syncing but cannot work out how to set up the shared document or what to call the room so that her students land in the same one.

The CRDT (conflict-free) pattern in the Zoom plugin's Collaborative Apps guide, from Anthropic's knowledge-work-plugins repository, gives the setup:

```javascript
import * as Y from 'yjs';
import { WebrtcProvider } from 'y-webrtc';

const { meetingUUID } = await zoomSdk.getMeetingUUID();
const ydoc = new Y.Doc();
const provider = new WebrtcProvider(meetingUUID, ydoc);
// Changes sync automatically via CRDT
```

The app imports `yjs` and takes `WebrtcProvider` from `y-webrtc`. It creates the shared document with `new Y.Doc()`, then passes the meeting UUID from `zoomSdk.getMeetingUUID()` as the room name, along with the document, to `new WebrtcProvider(meetingUUID, ydoc)`. From then on, changes sync automatically via CRDT.